**Q: Oops, I put a token into our Claude Code server-managed settings by mistake. I've deleted it and saved, so I'm fine now, right?**

Not yet: you also need to rotate that token. Server-managed settings are the Claude Code configuration that Owners on Claude for Teams and Claude for Enterprise plans edit in the claude.ai console. Taking a secret out of the current configuration doesn't erase it, because the secret remains in the earlier versions of that configuration. Treat removal as the first step and rotation as the second, so the value left in those earlier versions is no longer the one in use.